Empty or much weaker transcripts from the second microphone chunk onward, after a normal first chunk and with healthy-looking auth and request flow, should be investigated as a file-container problem before the Scribe language model is suspected. That guardrail for browser microphone pseudo-streaming to Zoom Scribe is in the Scribe troubleshooting guide of the partner-built Zoom plugin (anthropics/knowledge-work-plugins). Its likely cause is that only the first chunk was a valid container, and the rest were partial WebM/Opus clusters lacking fresh container headers, produced as `MediaRecorder` timeslice blobs.